To keep the documents of a lesson package from drifting apart, repeated material gets a single wording. The exit ticket that students see is identical to the one in the lesson plan and the one on the observation template. Tasks on student pages have the same count, numbers, contexts, reading level and cognitive load as those the plan describes. Problems, sources, vocabulary, look-fors and a context's numbers are likewise written one time and copied unchanged. The `k12-lesson-plan-creation` skill, included with Claude for Teachers, makes this a hard requirement in its output contract.